# Case study: four companies, one Azure outcome

Each company below linked a Microsoft Azure subscription in Anthropic's Verification Portal for Claude Platform. Every time, the portal verified access and then didn't link the subscription. All four left their setup in Azure as it was, because verification had already succeeded. Their next steps differed.

**A software vendor** sells a writing tool, and its own customers use Claude through that product. This fact settled the matter before anyone read the message: a company in that position doesn't link again. The vendor contacted its Anthropic account team.

The other three use Claude only internally, so the wording of the message decided what to do.

**A logistics firm** saw “No Claude usage found in Microsoft Foundry for this subscription”. Its engineers checked whether they use Claude in that subscription and found no Claude model deployed. They deployed one and linked again. With a model already deployed there, the right move would have been a message to the account team.

**A design studio** saw “Claude usage in this subscription is already linked somewhere else”. It linked the subscription once more, got the same text, and contacted the account team. That single retry belongs to this Azure message only. The broader “This account is already linked somewhere else” gains nothing from another attempt, as an account can be linked in only one place at a time. It calls for checking your other organizations and asking the account team or Anthropic support to move the link.

**A manufacturer** saw “This subscription couldn’t be linked”. It sent the subscription ID to its account team.